# Test plan: an importer for the Compliance API Activity Feed

This plan covers a Python importer that copies activities from the Activity Feed for a Claude Enterprise organization. Each case targets a change from December 8 or 9, 2026.

**Case 1: short pages.** A page can hold fewer than `limit` activities without being the last. Mock a short page with `has_more` set to `true`, and expect another request. In this loop, `fetch_next_page` and `store` are the importer's own helpers:

```python
while True:
    page = fetch_next_page()
    store(page)
    if not page["has_more"]:
        break
```

**Case 2: a key restricted to one organization.** From December 8, such keys returned sign-ins, sign-outs, and changes to the parent organization's security settings. The change reached parent organizations gradually, so run the importer against fixtures both with and without those activities.

**Case 3: a key for the parent organization.** Expect no difference. These keys returned the same activities as before.

**Case 4: sensitivity labels.** Since December 9, the feed has shown the Microsoft Purview sensitivity labels (MIP labels) of files that members upload to a chat or project. Labels launched in beta for Claude Enterprise organizations. The file metadata and chat messages endpoints can also return the labels of files in chats, so cover any code that reads those endpoints.

**Case 5: connector decisions.** The feed records approvals, denials, and blocks made by Enterprise Admin API keys. To show the connectors and connector requests beside them, read both through the Admin API's Connectors API. That access began December 9, in beta for Claude Enterprise organizations, for a Compliance Access Key with the `read:compliance_org_data` scope.